**How to take a cloud account from setup to a help request**

Follow this order when you link an AWS account, Google Cloud project, or Azure subscription in the Verification Portal and then find that its Claude Platform organization doesn't link.

**1. Complete the three setup stages in sequence.** First identify the cloud account, then grant verification access, and finally verify. Until verification succeeds, the portal keeps the attempt only in your browser, so other admins still see the account as not linked.

**2. Read the result of Refresh.** When you click **Refresh** on the linked account, the portal can answer “No Claude Platform organization was found for this account”.

**3. Check how old the organization is.** If you created the Claude Platform organization recently, **Refresh** may simply not have found it yet. Wait a few minutes and click **Refresh** once more. This retry applies only to a recently created organization.

**4. Ask Anthropic if you are still stuck.** You can contact your Anthropic account team or Anthropic support. Whichever you choose, put three items in the request:

- your organization's name
- the ID of the cloud account
- the exact message that you got

A request built that way might read:

> Organization: Northwind Labs
> Account ID: (the ID of the linked AWS account)
> Message: “No Claude Platform organization was found for this account”

Copy the message word for word from the portal, since a paraphrase such as “it can't find our org” isn't the exact message.